**Q: My Message Batch asks Claude Haiku 5.5 for a single word: positive, negative or neutral. A reviewer suggested `max_tokens=1024`. Isn't that far too much for one word?**

The limit has to cover more than the visible word. Claude Haiku 5.5 (`claude-haiku-5-5`) thinks by default, and those thinking tokens count toward `max_tokens`. Sizing the limit for the answer alone leaves no allowance for thinking, so 1024 is a suitable setting for this classification. In the Anthropic Python SDK, the request looks like this:

```python
from anthropic.types.message_create_params import MessageCreateParamsNonStreaming
from anthropic.types.messages.batch_create_params import Request

Request(
    custom_id=f"classify-{i}",
    params=MessageCreateParamsNonStreaming(
        model="claude-haiku-5-5",
        max_tokens=1024,
        output_config={"effort": "low"},
        messages=[{
            "role": "user",
            "content": f"Classify as positive/negative/neutral (one word): {text}"
        }]
    )
)
```

Here `i` and `text` come from enumerating the items you want classified.